Ask Aya, the AI support tool that the National Domestic Workers Alliance (NDWA) built on Claude, has worker governance at its center, according to NDWA's Alistair Stephenson. He said workers "help set the red lines, test the responses, shape the tone, and decide whether the tool is useful in the real moments they face on the job."